A developer who has just installed the `ant` CLI for the Claude API can survey it without opening a browser. Commands follow a `resource action` pattern, so two things need looking up: which resources exist, and what a given action takes. The resource list comes from running `ant --help`. The flags and parameters of one subcommand, such as creating a session in the beta namespace, come from adding `--help` to the end of it.

```bash
ant --help
ant beta:sessions create --help
```